Wanjiru is writing her own script to fetch code for Claude Code cloud sessions, and she needs three answers per run: which repository, which revision, and where to put it. Her first draft assumes the revision is always a branch name.

For the `checkout` lifecycle hook in a Claude Code self-hosted environment (public beta on Team and Enterprise plans), which replaces the runner's built-in clone and fetch, the runner supplies all three as variables:

- `CLAUDE_RUNNER_REPO_URL`: the URL to clone, after any `--git-host-rewrite` and `--git-ssh-rewrite` have been applied.
- `CLAUDE_RUNNER_CHECKOUT_PATH`: the absolute path where the working tree must be left.
- `CLAUDE_RUNNER_REPO_REF`: the revision as the session requested it.

Her branch-only assumption needs fixing. The revision can be a branch, tag, commit SHA, or full reference name such as `refs/heads/<branch>` or `refs/pull/<number>/head`, and an empty value means the repository's default branch.